A homework-help service runs on Claude Haiku 5.5 and Claude Sonnet 5.5. After compaction, the Claude API's beta summarization, it keeps recent turns with their thinking. The developer wants stale reasoning dropped automatically, but her requests use a thinking setting other than adaptive.

The relevant control is `block_binding`, which decides how to treat thinking blocks that fail the prefix check against their original conversation. On these two models it works only with `thinking: {"type": "adaptive"}`. Switching gives this Python setting, used with beta headers `compact-2026-09-04` and `thinking-binding-controls-2026-08-01`:

```python
thinking={
    "type": "adaptive",
    "block_binding": {"prefix_mismatch_behavior": "drop_block"},
}
```

If she stays with another thinking setting, two options remain. She can ensure every condition holds: compaction on a preserved-thinking model, kept turns unchanged and directly following the summarized messages, and the same `system` and `tools`. Or she can remove `thinking` and `redacted_thinking` blocks from the kept turns.